**The `WebFetch(domain:...)` allow rule**

A `WebFetch(domain:...)` entry in the `allow` list of a Claude Code settings file approves a domain in advance for WebFetch, the tool that reads web pages. This example approves `example.com`:

```json
{
  "permissions": {
    "allow": ["WebFetch(domain:example.com)"]
  }
}
```

The other way to approve a domain is to select **Yes, and don't ask again for `<domain>`** when a prompt offers that choice. Run `/permissions` in a session to confirm: the dialog lists the rule, and selecting the rule shows which settings it comes from.